An HR partner is asked what staff actually do with the time an AI tool frees up, and whether it changes how they feel about work. She wants a practitioner's observation to bring to the discussion.

Joe Tustin, Principal Technologist, Applied AI at the cybersecurity company Cyera, offered one in Anthropic's Cyera case study, describing what happened after Claude was rolled out company-wide. In his account, employees moved time toward duties that had been theirs all along: "People are finding it's not that it was never part of their job, but they never had time to do that part of their job." He also gave his view on enjoyment: "Once people get to that point where they're like, now I'm creating things because I'm having fun, I think people are enjoying it a lot more."